**The link arrives, but the customer cannot get back in**

Jonas maintains the iPhone app of a home internet provider. The link for returning to a Zoom support session reaches the app, but the attempt to get back into the session fails. He wants to know what to inspect.

The Zoom plugin for Claude, partner-built and kept in anthropics/knowledge-work-plugins, addresses this in its contact-center skill. Its iOS Common Issues page calls the problem "Rejoin URL Arrives But Rejoin Fails" and names two causes: a URL scheme mismatch, or a context that is not initialized.

According to the page, three things should be verified before calling the rejoin API:

- the URL types config,
- the rejoin URL settings,
- the context setup.

The order matters in the page's wording, since the checks come before the rejoin call. Jonas compares the two URL settings for a scheme mismatch and confirms that the context is initialized first.